# Media message types on the Zoom RTMS media WebSocket

MEDIA_DATA_AUDIO (14), MEDIA_DATA_VIDEO (15), MEDIA_DATA_SHARE (16, screen share), MEDIA_DATA_TRANSCRIPT (17) and MEDIA_DATA_CHAT (18) are the `msg_type` values for data on the Zoom RTMS media WebSocket. The Zoom plugin's manual example in anthropics/knowledge-work-plugins decodes `content` from base64 into a buffer for audio, video and share. Transcript and chat `content` is used as plain text, printed with `user_name`.

```javascript
const audioBuffer = Buffer.from(msg.content, 'base64');
```